The Microsoft Docs plugin for Claude includes three skills. They are named microsoft-docs, microsoft-code-reference and microsoft-skill-creator. The first guides documentation lookups, the second validates SDK code against official API references and working examples, and the third helps build custom hybrid knowledge packages for specific Microsoft technologies. These skills come in addition to the plugin's three core tools for searching and fetching Microsoft documentation.